# Troubleshooting: a custom webhook channel delivers nothing to Claude Code

**Setup.** Your error tracker or deploy pipeline has no channel plugin, so you built your own. A channel (research preview) is an MCP server that pushes messages from non-Claude sources into a running local Claude Code session. As a webhook receiver, it should deliver alerts to the session where Claude has your files open and remembers what you were debugging.

**Claude Code starts normally but the channel does not register.** During the preview, `--channels` accepts only plugins on the effective allowlist: the Anthropic-maintained list, or your organization's `allowedChannelPlugins` list if an admin set one. The startup notice gives the reason. Test a channel under development with the development flag:

```
claude --dangerously-load-development-channels server:<name>
claude --dangerously-load-development-channels plugin:<name>@<marketplace>
```

Neither this flag nor `--channels` appears in `claude --help` during the preview, but both work.

**The server connects and its tools work, yet no messages arrive.** An entry in `.mcp.json` is not enough to push channel messages. On claude.ai Team and Enterprise plans, and in Console organizations that deploy managed settings, `channelsEnabled` must be `true`. When it is off, it blocks the development flag too.

**Events stop after you close the terminal.** A channel spawns no cloud session, and events arrive only while your session is open. Run Claude Code in a background process or persistent terminal.

**Nothing works on your provider.** Channels are unavailable on Amazon Bedrock, Google Cloud's Agent Platform and Microsoft Foundry. They require claude.ai or Console API key authentication, with feature-flag fetching on.